Choosing between a short prompt and a more detailed rewrite of it involves looking at what each one produces. As of July 9, 2024, a developer working in Anthropic's Developer Console could place the outputs of different prompts next to each other and compare them there. The addition that made this possible was the output comparison mode.